**Planning a Claude chat app on `claude-sonnet-5-6`. After each compaction we continue from the compaction block alone and keep no older turns. Anything to worry about with thinking?**

No. The interaction between compaction and preserved thinking matters only when your application does two things at once. It sends thinking blocks back to a Claude model with preserved thinking, meaning a model that checks earlier thinking against the conversation that produced it. It also keeps turns after the compaction block, or after a summary or cut made by your own code. Your design keeps no turns, so the second condition isn't met. Revisit the rules if you later retain recent turns or compact in the background while still returning thinking blocks. Compaction with preserved thinking in the Claude API is in beta, under the `compact-2026-09-04` header.